**I'm used to creating an API client with no arguments, so I tried `Client::new()` in Rust. What's the right call, and should every task build its own client?**

In the Claude API Rust SDK (the beta `anthropic` crate), `Client::new(key)` expects an explicit API key as its argument. The counterpart of a zero-argument client is `Client::from_env()`:

```rust
use anthropic::Client;

let client = Client::from_env()?;
```

Choose `Client::new(key)` when your code already holds the key and you want to pass it in directly.

As for tasks, don't construct a new client for each one. Build a single client, then clone it wherever another part of the program needs it.